**I'm new to this and learn best from examples. What does a typical organization webhook block look like in the Anthropic Terraform provider, and what do the event names look like?**

The documentation for the `anthropic_beta_organization_webhook` resource gives this example:

```terraform
resource "anthropic_beta_organization_webhook" "example_beta_organization_webhook" {
  enabled_events = [
    "user_profile.enforcement_action_opened",
    "user_profile.enforcement_action_resolved",
  ]
  url  = "https://example.com/anthropic-webhooks"
  name = "Enforcement actions"
}
```

It subscribes to two event types, `user_profile.enforcement_action_opened` and `user_profile.enforcement_action_resolved`. The `url` is a placeholder HTTPS address that you would swap for your own receiver, and the `name` is a sample label for the endpoint.